**Q: Does `skills/list` return nested skills as a tree, or flag them as children somehow?**

Neither. SEP-2640, the Model Context Protocol (MCP) Skills Extension proposal (created 2026-04-23, Final), keeps publication flat. A nested skill, one that lives in a descendant directory of another skill, is published like any other: through its own `skills/list` entry or by explicit reference.

In the result of `skills/list`, the method that enumerates a server's skills, the nested skill has an ordinary entry, and nothing in the listing marks nesting. Its `uri` simply shares a path prefix with the enclosing skill's. For illustration, a skill named `rebase` inside `git-workflow` would give two independent entries with these URIs:

```
skill://git-workflow/SKILL.md
skill://git-workflow/rebase/SKILL.md
```